The maker of a birdwatching journal app tests prompts by hand from a desktop computer and also wants a container to summarize the day's sightings every night, with nobody watching. She plans to use one sign-in method for both jobs.

`ant`, the command-line tool for Claude Platform, supports several credential sources: interactive sign-in, API keys, named profiles and Workload Identity Federation. Her two jobs call for different ones.

The hands-on testing fits interactive sign-in, which is intended for local development and scripting on your own machine:

```bash
ant auth login
```

The nightly container is a non-interactive workload. For those, including CI pipelines, servers and containers, use Workload Identity Federation instead of `ant auth login`.